Organization skills and the skills of library-marketplace plugins can clash by name in Claude Enterprise. To clear such a clash, an administrator can remove the organization skill in claude.ai, or the caller can send the Plugins API request again with an upload or version that has no skill by that name. The conflicting name is reported in `error.details.skill_name`. Code that handles Plugins API errors can detect the case by a `409` status whose `error.details.error_code` is `skill_name_taken`.